# Design note: charting Claude Code plugin eval scores over time

A trend chart built from `claude plugin eval` JSON results should plot only scores that can be compared with one another. These are the rules for what to store and what to drop.

**Exclude unfinished suites.** A document with `partial: true` comes from a suite that stopped early. `partialReason` gives the cause: `cost_ceiling`, `interrupted` or `auth_failed`. Keep all three kinds off the chart.

**Exclude runs whose judges were skipped.** The cost ceiling, set with `--max-cost-usd`, can cause a run's judge graders (those scored by a second model) to be skipped. That run has `cases[].arms.with[].skippedPaidGraders` set to `true`, and its score can't be compared with fully graded runs.

**Key each series on the case.** Use `cases[].name` as the label and `cases[].aggregates.score`, the mean score of the runs with the plugin loaded, as the value. Treat `cases[].aggregates.delta` as optional, since it is left out when a case ran one arm or its arms aren't comparable.

**Store context with each point.** Three top-level fields describe the run itself:

- `costUsd` is an estimate at list price and includes judge calls.
- `durationSeconds` is wall-clock time in seconds.
- `claudeVersion` records which Claude Code version ran the suite.

A short Python filter applies the two exclusions, here dropping the whole document if any with-arm run skipped its judges:

```python
def chartable(result):
    if result.get("partial"):
        return False
    return not any(
        run.get("skippedPaidGraders")
        for case in result["cases"]
        for run in case["arms"]["with"]
    )
```